**Q: Can we use Enterprise Frontier Safeguards in a Claude Platform workspace and still leave the reviewing to Anthropic's staff?**

No. A workspace that uses Enterprise Frontier Safeguards (EFS) always has Anthropic Human Review off. Anthropic Human Review is the process in which a small team of approved reviewers at Anthropic looks at what automated safety monitoring finds in prompts and responses.

Automated monitoring still runs in an EFS workspace, but the reviewing moves to you. Once EFS is configured for the workspace, your own team receives a Safety Case to review in place of Anthropic's team, so learn how to review Safety Cases before making the change.